**Q: I searched for a flag like "enable repo skills" and found nothing. What am I missing?**

You don't need one. In Claude Managed Agents (beta), the ordinary request that mounts a GitHub repository is all it takes, and the root `.claude/skills` directory is scanned when the session starts. With the Python SDK, given an existing `agent` and `environment`:

```python
session = client.beta.sessions.create(
    agent=agent.id,
    environment_id=environment.id,
    resources=[
        {
            "type": "github_repository",
            "url": "https://github.com/org/repo",
            "mount_path": "/workspace/repo",
            "authorization_token": "ghp_your_github_token",
        },
    ],
)
```

This works in cloud sandboxes for agents whose `read` tool is enabled, as it is by default. The skills found are agent instructions that load without any review, so the URL must point to a repository you trust.